Characters that drifted, aspect ratios that broke and voiceovers that stopped matching the cut were common when a 30-second AI spot passed through five or six separate tools. The script came from a language model, keyframes from an image model, each shot from a video model, voice and music from audio models, and an editor assembled the result. Context was lost in the many manual handoffs. According to Anthropic's case study, this lack of direction was the challenge Runway faced before building Runway Agent on Claude.